`CMA_CONSOLE__TIMEZONE` corresponds to the setting `console.timezone` in self-hosted Claude Managed Agents. The value is an IANA time zone, and the default is `UTC`. It sets the zone of the daily check run by risk detection, the feature that flags risky agent sessions, and the zone of the times in emails. By default that check runs at 6:00 AM UTC. On Docker Compose and Kubernetes, put the setting in the settings file and not in a variable.

```yaml
console:
  timezone: UTC
```